**Why an MCP agent gets slower and less effective as servers are added**

An agent that spends more tokens, responds more slowly and performs worse after connecting to many Model Context Protocol (MCP) servers may be suffering from naive tool management. Two habits cause the trouble once the host application reaches hundreds or thousands of tools. The first is loading all tool definitions into the model's context window upfront. The second, which compounds the first, is routing large intermediate results through the model from one tool call to the next in a sequence.